**Which key do I use to block a connector through the API?**

*I'm new to the admin side of Claude Enterprise and want to automate blocking directory connectors. What kind of credential and permission does the call need?*

Use an Admin API key that has the `write:connector_requests` scope. That is the credential accepted by the Set Connector Request Block endpoint, `POST /v1/organizations/connector_request_blocks/{directory_connector_id}`, which stops your organization's members from asking for one directory connector. With the key stored in an environment variable, the request headers include:

```bash
-H "Authorization: Bearer $ANTHROPIC_API_KEY"
-H 'anthropic-beta: ce-connectors-2026-09-16'
```

The second header is required because the endpoint is part of the Claude API's beta Connectors API, which is available to Claude Enterprise organizations only.